# Annotated listing: one Python function, a real schema and an impossible one

The function below calls Claude structured outputs and parses JSON only when that is safe. Passing it a second schema exercises its failure branch.

```python
import json
import anthropic

client = anthropic.Anthropic()

def extract(model, schema):
    response = client.messages.create(
        model=model,
        max_tokens=1024,
        messages=[{"role": "user", "content": "Extract the name: John Smith wants a demo."}],
        output_config={"format": {"type": "json_schema", "schema": schema}},
    )
    if response.stop_reason == "end_turn":
        texts = [block.text for block in response.content if block.type == "text"]
        return json.loads(texts[-1])
    print(f"No usable output: {response.stop_reason}")

NAME = {
    "type": "object",
    "properties": {"name": {"type": "string"}},
    "required": ["name"],
    "additionalProperties": False,
}

ENDLESS = {
    "type": "object",
    "properties": {"next": {"$ref": "#"}},
    "required": ["next"],
    "additionalProperties": False,
}

extract("claude-opus-5-6", NAME)
```

**The `if` line.** `json.loads` touches the last `text` block only at `end_turn`. Every other stop reason is printed and treated as unusable. One of them is `schema_enforcement_failed`, which models later than Claude 5.5 can return for a response that misses its schema.

**`ENDLESS`.** Its required `next` property points back to the root, so every object needs another inside it and no JSON can ever match. Pass it to `extract` with a model that returns `schema_enforcement_failed` to trigger that stop reason on purpose. Recursive schemas aren't supported; the API accepts this one, and it should be used for this test only.

**`max_tokens=1024`.** The test needs at least 1,024. With less, the request can stop at the token limit before the schema failure appears.

**What the run leaves out.** With or without streaming, the test response's `content` is empty or contains only thinking. Cut-short JSON and strict tool calls therefore go untested. The call is billed like any other request.